Trainers at a software bootcamp want to present their screen, with sound, from inside the school's React video classroom. Yuki has to build the button that starts it.

The classroom runs on `@zoom/videosdk-react`, where the `useScreenshare()` hook manages screen sharing. The Zoom plugin's React Hooks reference shows it returning two values, `ScreenshareRef` and `startScreenshare`. The ref goes to a `LocalScreenShareComponent` through its `ref` prop, and a call such as `startScreenshare({ audio: true })` begins the share.

```tsx
const { ScreenshareRef, startScreenshare } = useScreenshare();

return (
  <div>
    <LocalScreenShareComponent ref={ScreenshareRef} />
    <button onClick={() => startScreenshare({ audio: true })}>
      Start Screen Share
    </button>
  </div>
);
```

Yuki renders the local component with the ref attached, as above, and calls `startScreenshare` from the button's click handler with the `audio: true` option.